**Getting the final answer in one follow-up**

One follow-up response was enough for `claude-sonnet-5-5` to report both the weather and the time in San Francisco in the Claude Cookbook's example (recipe dated March 5, 2025). The model had requested two tools in the same turn, and the client had sent both outputs back at once. On the Claude API, the way to make such a single follow-up possible is to put every output from a turn's parallel calls into the same user message, each as a `tool_result` block.